After a refactor, the code that builds Claude API requests for a real estate listing writer starts getting every call rejected with a 400. The developer's first instinct is to wrap the call in a loop and send it again.

A 400 with the error type `invalid_request_error` means there is an issue with the format or content of the request. The developer should read the `message` value in the response's `error` object and, if it names a problem with the request, correct the code that builds it. A 400 is also returned when usage reaches an organization or workspace spend limit that you set, so the message deserves a look first.

The error handler should not assume that `invalid_request_error` always means status 400. The Claude API might use the same type for other 4XX status codes that have no listed type of their own.